**Q: The invited org's owner accepted our Claude merge proposal, so I assumed we were finished. Why isn't it merged?**

A merge into a parent organization, the entity that stores shared single sign-on settings, needs approval on both sides and completes only when both are done. On the invited side, an Owner or Primary Owner accepts at claude.ai/settings/join-proposal. On the parent side, an Owner or Admin of an organization already under the parent approves from Organization settings > Organization and access > Pending Organizations, or through the link in the "Parent Organization Update: New Member Organization Proposed" email. The second step is likely the missing one. Only one approval is required when the person who initiated the merge is also an Admin/Owner in the invited organization.